Bypassing the pinned CLI version when running the wheel build script of claude-agent-sdk-python is possible by design. The verify skill in that repository calls the mechanism an intentional escape hatch, one that the release workflow leaves unused. Someone who needs to skip the pin in `_cli_version.py` passes the `--cli-version <v>` option to `build_wheel.py`.